**Q: My assumption is that any API key I give a Claude Managed Agent ends up readable in its container, so one careless `bash` command could print it. True?**

That isn't how `environment_variable` credentials work. When you supply an API key as an `environment_variable` credential, the sandbox (the container where the agent's tools execute) sees only a placeholder. The real key is substituted at egress, meaning as the request leaves the sandbox. A command that prints the variable inside the container would therefore show the placeholder.

Credentials in Claude Managed Agents are also write-only: you can store a value, but you can't read it back afterward. Supply the keys your job uses this way during session setup, along with any MCP server credentials and repo tokens.